An investigations manager at a Medicaid plan asks his team a question: when their claims review turns up a pattern nobody was checking for, what form should the fix take? Some patterns look mechanical, while others clearly need someone to weigh context.

The propose-detectors step of the fraud-detection skill in Anthropic's anthropics/healthcare repository splits its output along that line. It produces two kinds of proposal. The first is a deterministic detector, a script stub for a pattern that is a SQL join plus a threshold against a citable reference table. The second is an adjudicate-time check, a markdown file for a pattern that needs judgment but recurs often enough to write down. "Adjudicate" refers to the skill's stage in which Claude handles the judgment calls a rule engine can't. Both kinds of proposal appear in `proposed-detectors.md` for the manager's review.